**Picking an effort level for difficult Claude Code work**

When a stubborn bug or an architecture decision calls for Claude to keep reasoning as long as necessary, run `/effort` in Claude Code and choose max. That depth has a price, since usage limits drain faster, so turn it on for one session at a time. Complex coding and agentic tasks have a less expensive option that still gives deeper reasoning than the high level without spending all the tokens max would. That option is xhigh.